**Q: I've designed interfaces for years. Concretely, which aspects of a design does the Frontend Design plugin for Claude work on?**

The Claude marketplace listing for the Frontend Design plugin names four key design areas. Typography comes first, handled thoughtfully and with unexpected font pairings. Motion is the second area, covering orchestrated motion and interactions triggered by scrolling. The third is spatial composition, which uses asymmetry and elements that break the grid. Visual depth is the fourth, built through gradients, textures, and layered effects. The listing introduces these with "Key design areas include", so it presents them as main areas of focus for Frontend Design rather than as an exhaustive list.